A nightly backup job at a museum copies the add-on list for the curators' Slack channel. It crashes on an entry that doesn't look like any known ID, and it flags another as unknown.

Neither entry is corruption. Get Bundle Plugins, part of the Claude Tag API (beta, Claude Enterprise organizations only), returns everything a Bundle holds in one unpaginated response. A Bundle is the package of instructions and access attached to Slack channels or workspaces. Its plugin list can include:

* Plugins hidden from members after they were added
* Plugins that stopped loading because they were deleted, withheld by content scanning, or hidden with their marketplace
* Entries stored through claude.ai that aren't plugin IDs

The response doesn't show whether a plugin loads. The job can save these entries exactly as received, because the API lets you send all of them back unchanged.